**Same tool, different outcome each time**

Lena runs an agent that tidies a shared project folder. One call goes through untouched and the next waits for her approval, although the tool is the same. She suspects a flaky setting.

With the `auto` permission policy in Claude Managed Agents (beta), the server judges every invocation separately. The verdict sits inside the tool use event's `evaluation` object, in a nested `evaluated_permission`. Type `allow` says the server judged the invocation safe to execute without client approval. Type `ask` says the server reached no judgement, so the call is held for the client to approve:

```json
{
  "type": "auto",
  "evaluated_permission": {
    "type": "ask",
    "reason_code": "indeterminate"
  }
}
```

For `ask`, the only current `reason_code` is "indeterminate", though clients must tolerate other values. Lena's client answers a held call with a `user.tool_confirmation`. A third verdict, `deny`, means the call is not executed.